**Branching on status when a Bundle credential change fails**

Code that handles failed credential changes in the beta Claude Tag API (Claude Enterprise organizations only) can't assume a single HTTP status. Among the credential error codes, a `503` goes with `create_outcome_unknown`. A `409` goes with either `credential_host_in_use` or `credential_already_exists`, so `error.details.error_code` tells them apart. Every remaining code has status `400`. Together, these codes for requests that change a Bundle's credentials make up the credential errors.